One account may never reconcile cleanly at month end because the business's point-of-sale (POS) system lacks a connector to Claude. In that case Claude either goes through Zapier or builds a connector, prompted by the request "connect my POS". A bookkeeper's manual adjustment can likewise become a saved step in the following month's close when the owner says "make this part of the close". In Anthropic's Claude for Small Business, the typed equivalents of those two requests are `/build-connector` and `/build-agent`, in that order.